Lena sponsors a Model Context Protocol proposal and does not read TypeScript comfortably. She suggests letting the people who run the test repository decide whether the tests go far enough.

SEP-2484 (created 2026-03-27, Final) weighed that arrangement and rejected it. Making conformance maintainers the judges of sufficiency would concentrate veto power in a group that was not elected to approve specification changes.

Lena's lack of TypeScript is no obstacle, because the traceability-file model lets a sponsor verify completeness without reading test code. The file, `sep-NNNN.yaml`, maps each normative requirement to a check or a documented exclusion. She compares it with the SEP's Specification section and confirms that every MUST, MUST NOT, SHOULD and SHOULD NOT, plus RFC 2119 equivalents, has a row. What counts as normative is her call. The test code itself goes through the conformance repository's normal PR review.